Approval comes first: the marketplace listing says "the skills ask for your approval before any change." The same listing gives users a choice of input, either their own TikTok Ads Manager exports or a live link through the bundled PaidSync connector. The plugin described this way is TikTok Ads Skills by PaidSync.ai, a set of six TikTok Ads skills listed in the Claude marketplace.